Updating features for Zoom users in bulk needs no `{userId}` in the path: the request is POST `/users/features`, operation ID `bulkUpdateFeature`. Two checks work the same way, with GET `/users/email` (`userEmail`) for a user email and GET `/users/vanity_name` (`userVanityName`) for a user's PM room. The user summary comes from GET `/users/summary` (`userSummary`). These four endpoints are part of the Zoom Users API inventory kept by the Zoom plugin for Claude in anthropics/knowledge-work-plugins.